Some clinic deadlines must be counted from a triggering event or depend on jurisdiction, as with a response deadline, a statute of limitations or a notice window under a specific rule. The student and supervisor work out those dates and update the entry, because the deadlines skill will not. Until they do, the value stays as:

```
[VERIFY — student + supervisor compute]
```

A date printed in the triggering document (a summons hearing date, an ICE check-in date, a protective order renewal deadline) is entered directly. That is how `/legal-clinic:client-intake`, in Anthropic's claude-for-legal legal-clinic plugin, fills `due=` in its `/legal-clinic:deadlines --add` blocks.